An onboarding checklist is being drafted for contractors who will work on a theater's ticket-exchange chatbot, which calls Claude on Amazon Bedrock's `bedrock-runtime` endpoint. The lead developer wants to list what each machine needs before anyone installs an SDK.

The setup starts from an AWS account that already exists and has programmatic access configured. Three AWS CLI steps follow:

1. Install the AWS CLI at version `2.13.23` or newer. A contractor with an older copy should update it.
2. Set up AWS credentials with the AWS configure command, or find them by opening **Command line or programmatic access** in the AWS dashboard and following the directions in the modal window.
3. Confirm that the credentials work:

```bash
aws sts get-caller-identity
```

After that, each contractor installs either an Anthropic client SDK with Bedrock support or an AWS SDK such as `boto3`.